Multiplying 100,000 tokens by $6.25 per million gives $0.625 (USD), the cost of writing them to Claude Opus 4.8's 5-minute cache. That is the charge when Claude Opus 5.5 refuses a request that read those tokens from its cache and the retry on Claude Opus 4.8, with an identical prompt count, has no credit token. With the token, they are cache reads at that model's $0.50 per million, or $0.05. The token comes from fallback credit, in beta on Claude Platform.